A support operations manager inherited a prompt full of stern instructions and wonders why, after an upgrade, Claude's replies run long and trigger so many lookups. Anthropic lists three prompting anti-patterns that waste tokens with frontier Claude models. Verification rituals such as "double-check your work" or "verify twice before responding" are often taken literally. Thoroughness and emphasis boosters such as "Be maximally thorough" or "CRITICAL: YOU MUST ALWAYS…" can lead to verbosity and extra tool calls. Mandatory procedures and scratchpad scaffolds such as "think step by step in a scratchpad" can stack on top of native reasoning. On a customer support benchmark, Anthropic reports that with Opus 5, "verify twice" duplicated the order lookup on every refund. She can check her prompt for these patterns by running `/claude-api prompt-audit` in Claude Code.